**Q: I saved my worktree-creation prompt as `create_worktree.md` in `.claude/commands`. What do I type in Claude Code to run it and choose the worktree's name?**

Type `/project:create_worktree` followed by the name you want:

```
/project:create_worktree feature_a
/project:create_worktree develop
```

The first line creates a Git worktree named "feature_a", and the second creates one named "develop". A worktree is a complete copy of your project in a separate directory, tied to its own branch.

The name reaches your prompt through the `$ARGUMENTS` placeholder, which Claude Code replaces with whatever you pass to the command. Write `$ARGUMENTS` in `create_worktree.md` wherever the worktree's name belongs.